# Case sorting: five end-customer ZDR situations on Claude and their answers

Each case involves a company that builds on Claude and is considering zero data retention (ZDR) for its customers, known as end customers, on the models its ZDR terms cover.

**Case A.** *A business customer has had a user profile for months. Can it be offered ZDR?* The profile settles nothing. ZDR goes only to eligible business customers, not every end customer qualifies, and eligibility has to be checked.

**Case B.** *An eligible customer uses Claude for its staff and also serves Claude to its own customers.* Only the internal use can get ZDR.

**Case C.** *The company's product gives users no way to direct or prompt the model.* The first move is to check whether the terms are needed. A promptable offering is different: there, accepting the terms and checking end-customer eligibility are both required.

**Case D.** *Anthropic told the company that its end customers apply to Anthropic directly.* The company follows "Let end customers apply for zero data retention" in place of the standard process. On Amazon Bedrock, such customers become eligible only once Anthropic approves them, so the company sends each an enrollment link and checks for approval instead of judging eligibility itself.

**Case E.** *Access is on, and a customer is recorded as eligible and marked, but its requests haven't been moved yet.* The customer shouldn't be told that ZDR applies, because moving the traffic is one of the conditions. Setup has to be finished before the offer is made, unless Anthropic gave a later date for a specific model. In that case the steps for that model are due by that date, and the terms might have to be accepted sooner.